**I've written my Python function for a tool. How does Claude know what to pass into it?**

I'm new to tool calling with the Claude API. My function works when I run it myself, but I don't see how the model learns about it. What comes next?

**Answer:** The next step is to write a JSON schema for the function. A JSON schema is a structured description of data, and here it tells Claude which arguments your function expects and how to use it. Treat it as documentation written for Claude: the model reads the schema to understand when to call your tool and how to call it. The usual order is function first, schema second.